"Installation Information" is defined in the GNU GPL v3.0 for a User Product, meaning a consumer product or anything designed or sold for incorporation into a dwelling. It covers any methods, procedures, authorization keys or other information required to install and execute modified versions of a covered work in that product from a modified version of its Corresponding Source. The information must suffice to ensure that the continued functioning of the modified object code is in no case prevented or interfered with solely because modification has been made. The anthropics/skills repository reproduces the license for FFmpeg 7.0.2.